Record Heartbeat on Claude Platform on AWS is reached at the regional host `aws-external-anthropic.$AWS_REGION.api.aws`, and the request is signed with SigV4. This beta endpoint maintains the lease on a work item in a self-hosted sandbox environment. Along with the version and beta headers, the call sends `x-amz-security-token` and `anthropic-workspace-id`:

```bash
curl https://aws-external-anthropic.$AWS_REGION.api.aws/v1/environments/$ENVIRONMENT_ID/work/$WORK_ID/heartbeat \
    -X POST \
    -H 'anthropic-version: 2026-10-21' \
    -H 'anthropic-beta: managed-agents-2026-04-01' \
    --aws-sigv4 "aws:amz:$AWS_REGION:aws-external-anthropic" \
    --user "$AWS_ACCESS_KEY_ID:$AWS_SECRET_ACCESS_KEY" \
    -H "x-amz-security-token: $AWS_SESSION_TOKEN" \
    -H "anthropic-workspace-id: $ANTHROPIC_AWS_WORKSPACE_ID"
```